**Q: A colleague told me the Financial Datasets plugin for Claude is strictly about individual companies, with nothing on rates or the wider economy. Is that so?**

Your colleague is mistaken. The tool list for Financial Datasets in the Claude marketplace includes `get_interest_rates` and `get_macro_data`, whose names point to interest rates and macro (economy-wide) data. They sit beside general company and market tools: `get_company_facts`, `get_stock_price` and `get_news`. The listing's own description says that the plugin is for researching "companies and markets", and it names interest rates explicitly, along with news and real-time and historical prices.